**Q: Checking my reading of renewal-tracker in claude-for-legal: a deadline exactly 14 days away lands in orange only, not in both red and orange?**

That reading is correct. The renewal-tracker skill in the commercial-legal plugin of Anthropic's claude-for-legal repository defines its urgency bands as half-open intervals, so every cancel-by deadline lives in exactly one band. Red covers 0–13 days, orange 14–44 and yellow 45–89. Days 14, 45 and 90 are boundaries, and none of them is counted twice: day 14 is orange, day 45 is yellow, and day 90 falls past the default 90-day window. The skill's stated reason for this precision is that an off-by-one error here puts the most urgent items into the less urgent bucket.